**`group_by[]`, `filter[]` and spend totals.** With either parameter on the Claude API's beta Get Skill Usage endpoint (Claude Enterprise, `read:analytics` scope), `estimated_overage_spend` and `attributed_list_price` can total below the ungrouped value for the same skill over the same date or range. Those cuts exclude spend attributed to a member–skill pair that has no counted usage on that day. Grouping by user puts each user's own attributed spend in the row's `estimated_overage_spend`:

```
GET /v1/organizations/analytics/skills?date=2026-07-01&group_by[]=user_id
```